Confidence that a support agent would not give customers harmful or inappropriate responses rested on two things at Tidio: Claude's built-in safety guardrails and the security layers Tidio added itself. CTO Marcin Gwizdała said the guardrails make Claude "extremely difficult to jailbreak" and that it followed instructions and prompts better than the alternatives Tidio tested; Anthropic's customer story does not say which Claude version he meant. Safety and reliability had been the company's leading criteria for an AI partner. The agent in question is Tidio's Lyro.